**Q: When I @-mention Claude in a Slack channel, sometimes a thread opens under my message and the work happens there. What decides that?**

That is how Claude Tag, Claude working inside Slack, routes requests. A message that tags Claude at the channel's top level is picked up first by the channel's own session. When the task calls for investigation, for using tools, or for a longer back-and-forth, Claude Tag opens a working session in a thread under your message. From that point the thread is bound to its own session, and Claude carries out the task there and posts the result back into that conversation. Asking Claude to gather every open item from a channel is the kind of request that ends up in its own thread.